**Where to fetch the results of a Message Batch**

Accessing the results of a Message Batch in the Claude API takes a second request after the batch has been looked up. First call Retrieve a Message Batch, `GET /v1/messages/batches/{message_batch_id}`, and then request the URL that its response supplies. For the example batch `msgbatch_013Zva2CMHLNnXjNJJKqJ2EF`, that address is `https://api.anthropic.com/v1/messages/batches/msgbatch_013Zva2CMHLNnXjNJJKqJ2EF/results`, the batch path followed by `/results`. The response field that carries this URL is `results_url`.